A group on the Team plan that wants to measure Claude Code usage from subscription sign-ins has two APIs closed to it: the Claude Code Analytics API omits that usage, and the Claude Enterprise Analytics API requires Claude Enterprise. The plan decides what remains. On Team or Enterprise, the Analytics dashboard in claude.ai shows the usage. On any plan at all, including Pro and Max, the route that works is OpenTelemetry export from Claude Code.